An IT helpdesk bot is being designed for Microsoft Foundry (hosted on Azure). When a ticket escalates, the bot should get stricter instructions in the middle of the chat. The architect has penciled in Claude Opus 5.6 after seeing a colleague do this on Foundry.

The colleague's approach is a mid-conversation system message, a `role: "system"` entry appended to `messages` in the Messages API. Support depends on which Foundry hosting is used. Microsoft Foundry (hosted on Azure) lists six models for it: Claude Opus 5.5, Claude Opus 5, Claude Opus 4.8, Claude Sonnet 5.6, Claude Sonnet 5.5 and Claude Haiku 5.5. Microsoft Foundry (hosted on Anthropic) has a longer list that adds Claude Opus 5.6 and the Claude Fable and Claude Mythos models.

Staying on Azure hosting means picking one of the six, such as Claude Opus 5.5. Using this feature with Claude Opus 5.6 on Foundry means the Anthropic-hosted option.